An architect presents floor plans to clients through a browser-based meeting tool, and the shared picture changes size partway through. The front-end engineer needs the new width and height, and needs to know whether they describe a share being received or one being sent.

In the Zoom Video SDK for Web, `share-content-dimension-change` fires when share dimensions change. The payload carries `width` and `height` as numbers, plus a `type` that is either `'received'` or `'sended'`. The sending value is spelled `'sended'`, so a comparison against "sent" would never match.

```typescript
client.on('share-content-dimension-change', (payload: {
  width: number;
  height: number;
  type: 'received' | 'sended';
}) => {
  if (payload.type === 'sended') {
    console.log(payload.width, payload.height);
  }
});
```

The events reference in the Zoom plugin, a partner-built Claude plugin in anthropics/knowledge-work-plugins, lists this among the screen share events.